**An alert rule that caught reads and missed deletes**

At a real-estate agency, a script removes outdated listing templates stored as text documents in Claude projects. Its monitoring flags missing documents by comparing the full error text. Failed reads raise alerts, but attempts to remove an already absent document slip through.

In the Compliance API, a missing project document (`claude_proj_doc_...`) yields one of two 404 messages. From the document content and metadata endpoints:

```text
No project document found with the provided id.
```

From `DELETE /v1/compliance/apps/projects/documents/{document_id}`:

```text
No project document found with the provided id, or it has already been deleted.
```

The rule knew only the first. Since both responses share status 404 and the type `not_found_error`, the monitor should match on the status code and `error.type`. Message strings are stable enough for a runbook but might be reworded. This error does not apply to project files.